In a customer-support agent for a bike shop, the refund tool only appears after an order is located. The code inserts it into the tool list at that point, and requests to Claude Fable 5.2 then get rejected.

Claude Fable 5.2 has preserved thinking. Its prefix check treats `tools` as part of each thinking block's prefix, the content that came before the block, so altering `tools` invalidates all thinking already in the conversation. Adding a tool does this, and so does removing one, rewording one, or gaining tools when an MCP server connects.

The developer should stop changing the `tools` parameter: build it once per conversation and send that copy on every Claude API request. When the refund tool needs to become available, or go away again, the code adds or removes it in a system message, which is a `role: "system"` entry in `messages`.